When a food truck owner turns down her agent's proposal to reorder tortillas, the app currently fakes an answer from the ordering function that reads "owner said no". The developer suspects there is a cleaner way.

Claude Managed Agents has a dedicated reply for a rejection. The ordering function is a custom tool, which the client runs itself, and a call needing approval arrives as an `agent.custom_tool_use` event with `evaluated_permission` set to `"ask"`. If the owner declines, the TypeScript client sends one event:

```typescript
await client.beta.sessions.events.send(session.id, {
  events: [{ type: "user.tool_confirmation", tool_use_id: event.id, result: "deny" }],
});
```

The handling of that call ends there. The client doesn't run the ordering function and sends no `user.custom_tool_result`, so the faked answer can be deleted. Custom tools gained permission policies in `@anthropic-ai/sdk` 1.19.0.